**Q: Experienced dev, building a CI helper on Claude Fable 5.1. It submits snippets, some in a rare language, with a "will this build cleanly?" style prompt. What edits to the request cut mistaken refusals?**

Make two changes. First, drop the compile-check framing, which makes a safety-classifier false positive more likely on Claude Fable 5.1. Replace this question:

```text
Does this program compile without errors?
```

with this one:

```text
Are there any bugs in this program?
```

Second, for the lesser-known language, tell the model what the language is and how it works. Giving it access to the language's documentation is one way to do that. Both changes lower the odds of a blocked request, which the Claude API reports as `stop_reason: "refusal"`, but false positives can still occur afterward.